Before tagging a new version of a mobile app, a release manager notices that the build ships no file crediting the authors of its freely licensed libraries. He wonders whether this is an emergency or a chore. The `/oss-review` skill in Anthropic's claude-for-legal ip-legal plugin would rate it 🟡 Medium, the third of four severity levels.

Medium covers two cases. The first is a permissive license, such as MIT or Apache-2.0, whose attribution requirements haven't been wired into the build, for instance a missing NOTICES file or a missing LICENSE in the distribution. The second is transitive copyleft, meaning a copyleft package pulled in by another dependency, in a position that may or may not trigger obligations depending on how the library is consumed. He can run the check on his manifest:

```
/ip-legal:oss-review ~/code/my-project/package.json
```